**`cp -a --backup=simple --suffix=-old` for new CA files**

On a VM, this copy command installs a new certificate authority (CA) for Claude Code's self-hosted Agent Proxy:

```bash
cp -a --backup=simple --suffix=-old
```

Once every runner trusts the new CA, use it as root to copy that CA's new files into `/etc/agent-proxy`. Each old file is kept with `-old` added to its name. Run the copy once only, because a second run overwrites those `-old` files. Then restart the proxy and check it. To go back, rename each `-old` file over the new one and restart the proxy again.